To learn why Claude Code couldn't load an organization's server-managed settings, read the text inside the parentheses on the warning line. A value such as `authentication rejected (401)`, `network error` or `request timed out` identifies the failure, and these three are examples, not the whole list. This parenthesized text is the cause portion of Claude Code's "Remote managed settings failed to load" warning.